Lokalise, a localization platform that integrated Claude 3.5 Sonnet, saw up to a 5% increase in translations ready to publish without post-editing after adding Claude. Post-editing is the manual correction of an AI translation. The increase applied to selected language pairs and was measured against Lokalise's baseline using other models, according to the Lokalise case study on claude.com.